Cross-model compatibility in preserved thinking is partial and can run one way. Preserved thinking is the Claude API feature that determines which thinking blocks (reasoning sent back from earlier turns) a model can use, and each model reads blocks from only some others. Claude Fable 5.1 reads blocks from Claude Opus 5.5, while Claude Opus 5.5 cannot read blocks from Claude Fable 5.1. Look up the exact pair before a switch, because moving to a more capable model can also drop the reasoning.